An analyst at an insurance broker keeps only the first three hits from her vector search. Scrolling through the longer list, she often spots a more useful passage around tenth place that never reaches the answer.

Re-ranking with Claude, Level 3 of the Claude Cookbook's retrieval augmented generation guide (July 2024), addresses this. The Python function `retrieve_advanced` fetches 20 candidates by default, shows Claude their summaries with index numbers, and keeps the 3 that Claude ranks most relevant:

```python
documents, context = retrieve_advanced(query, db, k=3, initial_k=20)
```

In the recorded run, which used Claude 3 Haiku for generation and Claude 3.5 Sonnet as judge, the re-ranker often promoted documents from deep in the search results. From 20 candidates it chose indices [1, 19, 10] for one question and [9, 5, 0] for another. Indices start at 0, so 19 was the last candidate. A plain top-three cutoff would have discarded it.